A developer who wants to run an agent on a ready-made harness in managed infrastructure needs a Claude API key and works on the Claude Platform, setting everything up through an API. Claude Tag, the Slack product configured on claude.ai, is not the tool for this job. The product that fits is Claude Managed Agents, and the interface used to configure it is the Managed Agents API.